Writers at a board-game publisher ask why half the playtest conversations in an old project have vanished, although the admin tool reported that its removal failed with "nothing was deleted."

On the Compliance API, that phrase covers a single request. The project and file deletes of the new projects experience use it in two 503s, with error codes `deletion_not_run` and `organization_data_location_unknown`. An earlier request for the same project might have deleted some of its sessions, and an earlier call might even have deleted the whole project. The tool therefore shouldn't tell users that the project is intact.

After such a failure, check whether the project is already gone. Retry only when the `x-should-retry` header is `true`. If the content still needs deleting, contact your Anthropic representative and include the value of the `request-id` response header.